Priya is a solo game developer who wants players in her Unity game to see and talk to each other over live video. Before writing any scripts, she asks which piece of the project should sit in the middle.

The Zoom Plugin, a partner-built Claude plugin in the anthropics/knowledge-work-plugins GitHub repository for planning, building and debugging Zoom integrations, answers this in its Video SDK Unity reference, `partner-built/zoom-plugin/skills/video-sdk/unity/concepts/architecture.md`. The architecture there centers on a Session Manager Script. The Unity scene and UI call into the Session Manager, and the Session Manager updates the scene in return.

That script is central because it also calls the Zoom Video SDK Unity Wrapper and the Token API, and it receives the SDK event callbacks. Priya therefore has her buttons call the Session Manager and lets it update what appears on screen.